**Q: Just checking: with the Zoom plugin's sample client, calling `connect()` fetches the access token for me, so I don't need to get one first. Right?**

Right. The `connect()` method of the example `ZoomWebSocketClient`, from the partner-built Zoom plugin in Anthropic's knowledge-work-plugins repository, begins by awaiting `getAccessToken()`. It then opens the socket at `wss://ws.zoom.us/ws` with the subscription ID and the token as query parameters:

```javascript
await this.getAccessToken();

const url = `wss://ws.zoom.us/ws?subscriptionId=${this.config.subscriptionId}&access_token=${this.accessToken}`;

this.ws = new WebSocket(url);

this.ws.on('open', () => {
  console.log('WebSocket connected');
  this.reconnectAttempts = 0;
  this.startPing();
  this.scheduleTokenRefresh();
});
```

Once the `open` event fires, the client resets its `reconnectAttempts` counter to 0, starts the ping interval that keeps the connection alive, and schedules the token refresh.